Amara runs research for a small investment newsletter and already keeps her article archive in MongoDB. She wants a Claude chatbot to answer from that archive, but she has only ever browsed the database by hand and does not know how Python code would reach it.

In the Claude Cookbook tutorial "How to build a RAG system using Claude and MongoDB" (March 6, 2024), that connection comes from PyMongo, installed under the package name `pymongo`. PyMongo is a Python toolkit for MongoDB that enables interactions with a MongoDB database. The tutorial builds a RAG (retrieval-augmented generation) chatbot, in which Claude models respond using context retrieved from the database, so a MongoDB library is part of its setup. The install cell lists it first:

```
%pip install pymongo datasets pandas anthropic voyageai
```